The call `client.messages.create({ ..., stream: true })` in the Anthropic TypeScript SDK returns only an async iterable of stream events, which arrive from the Claude API as Server-Sent Events (SSE). It does not build up a final message object, so it uses less memory than the helper `client.messages.stream(...)`.

```typescript
const client = new Anthropic();

const stream = await client.messages.create({
  max_tokens: 1024,
  messages: [{ role: "user", content: "Hello, Claude" }],
  model: "claude-opus-5-6",
  stream: true
});
for await (const messageStreamEvent of stream) {
  console.log(messageStreamEvent.type);
}
```